**Managing marketplaces without leaving Claude Code**

Inside an interactive Claude Code terminal session, you can add a plugin marketplace, see your marketplace names, or refresh or drop one. Adding with an argument reports the outcome, while adding without one brings up the **Add marketplace** input. Names are printed inline. Refreshing and removing go through the **Marketplaces** tab and act on a marketplace when you name it.

```text
/plugin market update your-marketplace
/plugin market rm your-marketplace
```

These are subcommands of `/plugin marketplace`, shortened here to `market`: `add`, `list`, `update` and `remove` (or `rm`). Typed bare, the command shows nothing.